Owen's research assistant sometimes prints half a paragraph as though it were finished, sometimes prints nothing, and once kept running lookups until he killed it.

A Model Context Protocol (MCP) client that calls Claude needs two guards. The first is `stop_reason`, the response field that says why Claude stopped. The Python client from the "Build an MCP client" tutorial (Python MCP SDK 2.4.0 or higher, model `claude-haiku-5-5`) shows a `max_tokens` reply as incomplete and reports a `refusal` as declined, so neither is mistaken for a complete answer.

The second guard is a cap on the tool loop, so a query that never settles still returns:

```python
MAX_TOOL_TURNS = 10
```

Owen can raise or lower this constant to allow more or fewer rounds of tool calls per query, but he should keep a cap in place.